# Review: a draft sign-in message for Claude Code

An administrator rolling out Enterprise Admin Console management of Claude Code wrote this draft. The organization set an OpenTelemetry collector and uses in-app Entra ID sign-in with the `device-code` flow.

```text
1. Run: claude auth login
2. "Login successful." means you're signed in.
3. Run /login and accept the confirmation.
```

**Step 1 stops early.** Developers sign in on each computer, select the organization in the browser, click Authorize, and paste any code that the browser shows into the terminal. They then close open Claude Code sessions and run `claude`.

**Step 2 is wrong.** The line to expect is "Signed in to the organization". "Login successful." signals another account, and the developer should rerun the command.

**Step 3 is too loose.** With a `device-code` or empty flow, developers enter Claude Code's code on Microsoft's page. "Yes, continue" is correct only when Claude Code shows their own account, or shows none and they entered the code themselves. Otherwise they select "No, cancel". In `claude auth login --organization-gateway`, y plus Enter continues and Enter alone cancels.

**Telemetry is missing.** The collector receives the computer user name and usage figures such as token counts. End-user attribution adds the sign-in name or email, computer name collection adds the computer's name and ID, and content capture adds prompts, Claude's responses, and tool inputs and outputs. Point developers to the Telemetry row in `/status`.

**Other gaps.** A complete message names the organization and explains provider credentials or the sign-in to the gateway, Amazon Bedrock proxy, Google Cloud, or Microsoft Foundry. It also covers any proxy or certificate that managed settings used to set, what administrators see if usage analytics is on, and what the sign-in changes.